A product manager at a developer-tools startup must choose how hard the assistant thinks out of the box. A deeper setting could raise customers' bills and waits, while a lighter one could hurt results.

Factory, which builds AI coding agents for the enterprise, faces the same choice. There the effort setting, meaning how much a model reasons, checks and explores before it answers, affects what customers pay and how long they wait. Zimu Li, Member of Technical Staff at Factory, stated the rule: "We default to the reasoning level that best balances cost and results." Historically that balance landed on a high effort setting. Anthropic's article "How to evaluate new models: four best practices from six teams" reports this policy and recommends sweeping every effort level, setting a default and revisiting it with each new model.